`get_text_edit_schema` is a Python helper in the Claude Academy course "Building with the Claude API" that takes a model name and returns the matching schema stub for Claude's text editor tool. It checks whether the name starts with "claude-3" and returns one of two dictionaries, each holding a `type` and a `name`, to be included in Claude API requests:

```python
def get_text_edit_schema(model):
    if model.startswith("claude-3"):
        return {
            "type": "text_editor_20250124",
            "name": "str_replace_editor",
        }
    else:
        return {
            "type": "text_editor_20250728",
            "name": "str_replace_based_edit_tool",
        }
```